`client.beta.sessions.create` in the Python SDK opens the Claude Managed Agents (beta) session that an outcome, a rubric-graded target result, will run in. The call references an agent through `agent` and an environment through `environment_id`, and it can carry a `title`:

```python
session = client.beta.sessions.create(
    agent=agent.id,
    environment_id=environment.id,
    title="Financial analysis on Costco",
)
```

Here `client` is an `Anthropic()` client. The agent and the environment are created separately, and both must exist before this call is made.